To check whether recent edits improved a subtitle-timing assistant, a developer wants to run one clip through the current setup and through an earlier one. Her workaround has been copying the old instructions into a duplicate assistant.

Claude Managed Agents (beta) makes the duplicate unnecessary, because the `agent` field of CreateSession selects the version. A string ID is shorthand for the agent's latest version:

```json
{ "agent": "agent_abc123", "environment_id": "env_abc123" }
```

An object with `type`, `id` and `version` names a specific one:

```json
{
  "agent": { "type": "agent", "id": "agent_abc123", "version": 4 },
  "environment_id": "env_abc123"
}
```

She creates one session each way and compares results. The string follows whichever version is latest when the session is created, so the baseline side needs the object form. In Python and TypeScript, `client.beta.agents.versions.list` lists an agent's versions.